An associate on secondment to a bank's legal team is reviewing an AI-drafted analysis. One citation gives a statute's effective date and another points to a lettered subsection. She wants to know which is more likely to be made up.

The reg-gap-analysis skill (privacy-legal plugin, Anthropic's claude-for-legal repository) answers through the tags it puts on citations from model knowledge.

`[verify]` marks citations that are real but should be verified: specific implementing regulations, agency guidance, case holdings, thresholds, effective dates and newly enacted state statutes. The effective date falls here.

`[verify-pinpoint]` marks pinpoint citations, which point to an exact spot in a text: specific subsection letters, volume/page numbers, paragraph numbers and regulatory subpart references. The lettered subsection falls here. Pinpoints carry the highest fabrication risk, and the skill says they should always be verified against a primary source.